If you reach Google services through a Private Service Connect endpoint that carries your own DNS name, Claude Code's self-hosted Agent Proxy doesn't count that name as a Google API host. This matters for the secrets file entry with `identity: gcp_access_token`, where calls to anything other than Google's API hosts are refused. Fill that entry's `allowed_hosts` with Google API hosts alone, such as `storage.googleapis.com` or `bigquery.googleapis.com`.